When 128K output tokens on the synchronous Messages API are too few, batch processing offers a beta route to 300k, but only on certain models. Claude Haiku 5.5 qualifies, as do Claude Sonnet 5.5, Sonnet 5 and Sonnet 4.6, and Claude Opus 5.5, Opus 5, Opus 4.8, Opus 4.7 and Opus 4.6. A team on Claude Mythos 5.1 will not find its model among them. For a supported model, the request goes through the Message Batches API with the `output-300k-2026-03-24` beta header.